**Calls that still fail after you allow an organization**

Sending session events and running a deployment are two examples of requests that fail from a Claude Code cloud session no matter which organizations the **Capabilities** page allows, whether that is one Claude Console organization or all of them. A program that depends on such requests should run outside the session, for instance on your machine, in CI, or on your servers. This guidance covers any program that creates or changes Managed Agents resources.